**I copied `client.beta.organization.users.list` into a C# project. Does the C# SDK really use those lowercase names?**

No, that spelling is Python's. Anthropic's C# SDK uses PascalCase for every step of an Admin API accessor, and the parameters go in an object initializer. The request for organization members is:

```csharp
client.Beta.Organization.Users.List(new() { Limit = 10 })
```

To visit every member rather than one page's worth, take the page you get from that call (named `page` here) and iterate over `Paginate()`, which loads further pages automatically:

```csharp
await foreach (var u in page.Paginate())
{
    // use u
}
```

The Admin API, which manages the organization itself and doesn't send messages, is in SDK releases from August 26, 2026 on.